**When an explicit tool list blocks skills**

A Claude Agent SDK session that enables skills and also supplies its own `tools` list needs one particular entry in that list for Claude to invoke them: `"Skill"`. No matching step is required for `allowedTools`, since the SDK adds the enabled skills to it on its own whenever the `skills` option is set. Check for `"Skill"` each time you combine `skills` with an explicit `tools` list.